**`user_profile_already_linked` covers both directions of a link**

`user_profile_already_linked`, in the Claude Platform OAuth beta, describes either of two conflicts. In one, the customer's Claude organization (its account with Anthropic) already has a link to your app through a different user profile. In the other, the user profile already has a link to your app through a different organization. The error can arrive as a query parameter on your redirect URI. The token endpoint can return it too, when the profile or organization was linked another way between the approval and the code exchange.